Will a message end the agent's open scripts after a stop? On the primary thread in Claude Managed Agents (beta) with async tools, it won't after a refusal, a `billing_error`, the tool use or compaction limit, or another `exhausted` error from a model request, and at the budget it gets a 400 error. One stop remains: another `exhausted` error (`retry_status` type `exhausted`) from outside a model request. There the message ends scripts if it arrives before the thread goes idle, sparing those that wait only on you, except when the error came as the thread started to run again.